**Design note: technical reference answers for a Claude documentation eval**

This note looks at the end-to-end evaluation in the Claude Cookbook guide on retrieval augmented generation (RAG), published July 2, 2024. RAG lets Claude answer from a knowledge base, which in this guide was the Claude Documentation.

**Judge contract.** In the recorded run, Claude 3.5 Sonnet served as judge. It compared a Generated Answer from the RAG system with a Correct Answer. Its output had two parts: reasoning in `<explanation>` tags, and true or false in `<is_correct>` tags. The verdict records the outcome, while the explanation shows a reviewer which points the judge compared.

**What the references pinned down.** Three technical examples show the level of detail, and the generated answers passed all three.

- *Streaming formats.* The reference held that a Messages stream may carry multiple content blocks of varying types, and is for that reason more complex than a Text Completions stream.
- *Streamed tool use.* The reference described a process. Tool use content blocks come as partial JSON strings in `content_block_delta` events, the client gathers those strings, and it parses the full JSON after `content_block_stop` arrives. Pydantic or the SDK helpers can do the parsing. The judge went through these points as a numbered list.
- *Embedding format.* The reference gave two options. With no format specified, embeddings are returned as lists of floating-point numbers. With the format set to "base64", they are returned as Base64 encodings.